Resending a request body on a retry or redirect depends on `GetBody`: if it is missing, neither `net/http` nor later middleware can do it. An out-of-date `ContentLength` causes `net/http` to fail the request. For those reasons, middleware in the Anthropic SDK for Go that swaps in a new `req.Body` has to set both fields too. Middleware that consumes all of `res.Body` up front must close it and restore a readable copy. Missing any of these steps is an Important finding under the repository's own rules in the anthropic-sdk-go `REVIEW.md`.